A `user` message in any remote session can contain text that Anthropic's servers added for Claude. Remote sessions are those returned by the Compliance API remote session endpoints for Claude Enterprise, such as Cowork in the cloud and Claude Tag. The transcript omits a portion of this added text, and the portion that remains is not always marked as coming from Anthropic.